**I figured `ANTHROPIC_AUTH_TOKEN` renews in the background since `ant` manages my login. Am I wrong about that?**

Yes. An OAuth token from the Anthropic CLI (`ant`) is short-lived, and after you copy it into an environment variable nothing refreshes that copy. A script that runs for a long time against the Claude API has to fetch the credential again before the token expires.

Fetching again takes no separate refresh step, because `ant auth print-credentials` refreshes the token itself when that is needed. Re-run the load line at suitable points in the job, for example ahead of each stage:

```sh
set -a; eval "$(ant auth print-credentials --env)"; set +a
python my_script.py
```

For raw HTTP, writing `$(ant auth print-credentials --access-token)` inside each curl command's `Authorization: Bearer` header asks `ant` for the token on every request.